CMEK key unreachability describes a situation where Anthropic can't reach a customer-managed encryption key, with an outage of the customer's key management service (KMS) as one possible cause. Claude requests that store data under the key might still succeed for up to 1 hour. Past that point they fail until Anthropic can reach the key again. On Claude Enterprise, the affected requests include messages in chat and in voice mode.